An SDK maintainer named Hana reads that Tier 1 SDK betas for the Model Context Protocol (MCP) are due "1.5 months before release". She opens a calendar and starts counting backwards to work out the day herself.

That arithmetic isn't how she should find the deadline. MCP SEP-3398 (Release Cycle Updates, accepted 2026-10-14) states every release milestone in months on purpose, so the stages are easy to compare on one scale: next-cycle planning starts 2 months before release, the SDK beta falls at 1.5 months, hard freeze at 1 month, and release at 0.

The exact deadlines come from the calendar published for each cycle, where the release managers also confirm the release date itself. Hana should use the month figures to understand the order and spacing of milestones, and copy the actual beta date from that cycle's published calendar.